Every time her consultancy signs a client, Aisha sets up a separate area for that project inside the company's Anthropic organization by hand. The onboarding system is written in Go, and she wants it to do the setup itself.

Such an area is a workspace, and the Anthropic Go SDK manages workspaces through the beta service `client.Beta.Organization.Workspaces`. To create one, she calls `New` with an `anthropic.BetaOrganizationWorkspaceNewParams` value. The method sends POST /v1/organizations/workspaces and returns `*anthropic.BetaWorkspace`.

```go
// params is an anthropic.BetaOrganizationWorkspaceNewParams
workspace, err := client.Beta.Organization.Workspaces.New(ctx, params)
```

The same service offers `Get`, `Update`, `List` and `Archive` for later in the project. Its three sub-services, `RateLimits`, `Members` and `ServiceAccounts`, handle a workspace's rate limits, members and service accounts.